Henrik has used Claude Code for a long time and recently updated it. He still keeps hitting "There's an issue with the selected model", and the same bad model name returns however often he picks another.

The history of the model check explains this. Before v2.1.200, Claude Code saved an unrecognized model string and failed only on the next request, with the "There's an issue with the selected model" message. Current versions refuse such a switch up front with the "is not a recognized model id" error and keep the current model.

That check doesn't repair a model value saved before v2.1.200, so updating alone leaves Henrik's old value in place. He has to go through the locations where a model can be set in Claude Code, such as settings and the `ANTHROPIC_MODEL` environment variable, and remove the stale value.